**Reacting to background events without polling (Python Agent SDK)**

When Claude needs to respond to things as they happen in the background, it does not have to check repeatedly for changes. The Claude Agent SDK for Python includes a tool that keeps a source running and pushes each event to Claude, and its name is `Monitor`. Events can come from a script, set through the `command` input, or from a WebSocket, set through the `ws` input, which needs Claude Code v2.1.195 or newer. Exactly one of these inputs must be supplied per call: not both, and not neither.